**To halt further spending, I want to set a Claude Managed Agents session's cap to exactly what it has consumed, which is $3. Will a value of "3" do it?**

No, for two reasons. The `budget` amount is in cents, so "3" means three cents, "300" means $3 and "500" means $5. Even "300" is not allowed here: when UpdateSession (`POST /v1/sessions/{session_id}`) changes the cap, the new value must exceed the list cost already consumed, so a value equal to or below it is out.

The cap can move in either direction within that rule. With $3 consumed, you could lower a $20 cap to "400" or raise it to "2500". The endpoint is part of the Managed Agents beta (`anthropic-beta: managed-agents-2026-04-01`).